**What a campaign brief contains before design begins**

Seven items define the sample boutique campaign in Anthropic's small-business plugin before any calendar is drawn up: a product to push hard, a category to hold steady, a seasonal opportunity, an offer, channels, a cadence and a voice. In the example, the cadence is "3× per week, Mon/Wed/Fri, 10 AM ET" and the voice is "Warm, conversational, light humor. No corporate copy." This brief is output from the content-strategy skill, approved by the owner, and it serves as the input to the canva-creator skill's worked example.